**Keys of a hill-climbing `results.jsonl` row**

A `results.jsonl` row records one repetition of one eval case in the `/claude-api hillclimb` workflow for improving a Claude-powered app. `prompt` holds the full prompt text, which the report shows. `tags` is ordered, and `tags[0]` is the primary grouping key. `prompt_id` may also be spelled `id` or `case_id`, but performance keys are read by exact name.

```json
{ "prompt_id": "case_17", "rep": 0, "prompt": "...full prompt text...",
  "tags": ["topic-a", "hard"],
  "grade": {"pass": 1, "quality": 7.2, "verbosity": 3.0},
  "explanation": {"quality": "Cites two sources; balanced."},
  "model": "claude-opus-5-6",
  "latency_s": 12.4,
  "tool_calls": 2, "web_searches": 1,
  "usage": {"input_tokens": 1200, "output_tokens": 480} }
```